**Q: Got `connector_requires_setup` when approving a connector request. Is there a parameter I'm missing?**

Nothing you add to the call will fix it. The Admin API's Approve Connector Request endpoint (`POST /v1/organizations/connector_requests/{directory_connector_id}/approve`) returns HTTP 400 with `connector_requires_setup` when enabling the connector needs input that only claude.ai's settings can take, so the connector cannot be enabled through the API. This happens while your organization has no Connector for that directory listing. The error's `details.setup` says which input is needed.

Hand the job to an owner. When an owner enables the connector in claude.ai, that action approves the Connector Request.

The endpoint is in the beta Connectors API (header `anthropic-beta: ce-connectors-2026-09-16`). It serves Claude Enterprise organizations only, not Claude Console organizations or organizations with HIPAA readiness enabled.